**Q: With Zoho Books connected, the Small Business plugin's month-end close can pull my bills, journals and aging report directly, correct?**

No, none of those three. The Zoho Books reference of the month-end-prep skill, in Anthropic's Small Business plugin, says the connector does not hold bills, vendor payments, bank transactions or a bank feed, journals, or any report, which rules out the P&L, cash flow and aging reports. The skill instructs Claude to state this limit in the close packet. Its reason is that an accountant reviewing the packet needs to know which parts were read from the connector and which came from an export.